**`description` and `"strict": true` against invalid tool calls**

Two parts of a Claude API tool definition address invalid tool calls. The `description` is the plain text explanation of the tool. Because an invalid call usually means that Claude didn't have enough information to use the tool, make descriptions more detailed during development. Setting `"strict": true` turns on strict tool use, which makes each completed call match the tool's `input_schema`, the JSON Schema of its parameters. The setting is added to the tool definition:

```json
{ "strict": true }
```